Suppose a Claude Managed Agents (beta) agent with a pinned inference geography stops yielding new sessions, while its running sessions reject additional turns. That pattern occurs when the workspace has stopped allowing the pinned value. Since workspaces depend on geo checks for data residency and compliance, an earlier approval of the pin does not carry forward. Compare `inference_geo` in the agent's `model` object with the workspace's current `allowed_inference_geos` list.